Removing a session's transcript is up to you in Claude Managed Agents (beta): sessions hold state, and their transcripts remain until you delete them. On the question of data retention terms, the general answer is that Managed Agents does not qualify for Zero Data Retention, abbreviated ZDR. A single exception applies, and it needs two conditions at once: the deployment is self-hosted Managed Agents, and it falls under Legacy ZDR.